Consider a long coding session on Claude Opus 4.8 in which the application wants to give new instructions after many turns, without losing prompt cache hits. From May 28, 2026, it could put those instructions in the `messages` array as a `role: "system"` message following a user turn, provided that the position obeyed the placement rules. No beta header was required. Anthropic launched this capability under the name mid-conversation system messages.